**Narrowing a list of Sentry issues**

A Sentry issue search accepts a `limit` of up to 100 along with a `cursor` parameter. The time range is set with either `statsPeriod` (`24h` and `14d` are examples) or ISO-8601 `start`/`end`. Both `environment` and `project`, given as numeric ID or slug, can be repeated. Ordering uses `sort`: `date`, `new`, `freq`, `user`, `trends`, `inbox` or `recommended`. Bare short IDs work in `query` with `shortIdLookup=1`. The `sentry-api` skill reference in Anthropic's claude-tag-plugins repository lists these for the org-wide and per-project issue endpoints, which share a query grammar:

```
GET /api/0/organizations/{org}/issues/?statsPeriod=14d&sort=freq&limit=100
GET /api/0/projects/{org}/{project}/issues/
```